One Claude Code marketplace repository can hold several plugins that each follow their own version history, because every release tag begins with the name of its plugin. After the name come `--v` and the version, which has to equal the `version` in that commit's `plugin.json`. Version `2.1.0` of `secrets-vault` is thus tagged `secrets-vault--v2.1.0`, following the pattern `<plugin-name>--v<version>`.